# Test plan: edge cases in an MCP connector migration

These cases check Messages API requests after a move from the deprecated `mcp-client-2025-04-04` version of the MCP connector (beta) to the current format. The connector lets Claude use remote Model Context Protocol servers. In the current format, an MCPToolset (type `mcp_toolset`) in `tools` holds each server's tool settings.

**Case A: the server had no `tool_configuration`.** The old request enabled every tool. Expect a toolset anyway, with nothing beyond its type and server name:

```json
{"type": "mcp_toolset", "mcp_server_name": "example-mcp"}
```

Fail the case if the toolset is missing, or if it contains `default_config` or `configs`.

**Case B: the server had `tool_configuration.enabled: false`.** The old request switched the server off. Expect this entry in `tools`:

```json
{
  "type": "mcp_toolset",
  "mcp_server_name": "example-mcp",
  "default_config": {"enabled": false}
}
```

Fail the case if the output looks like Case A, because that shape enables all tools.

**Case C: connection fields survive.** Compare `type`, `url`, `name` and `authorization_token` in `mcp_servers` before and after. Each value must be identical, since the migration moves tool settings only.

**Case D: names line up.** For every toolset, `mcp_server_name` must repeat the `name` of its server. A server named `example-mcp` needs a toolset that says `example-mcp`.

**Case E: the header is current.** Fail the case if the request still sends `mcp-client-2025-04-04`, which no platform lists as a required header. For a build that targets all supported platforms (Claude API, Claude Platform on AWS, Claude Models on Google Cloud (Anthropic managed) and Microsoft Foundry), accept `mcp-client-2026-11-21` or `mcp-client-2025-11-20`.